**Q: My function ran and I have its output. Do I send that to Claude as an assistant message, or just as plain user text?**

Neither. Anthropic's Python support chatbot example returns a client-side tool result to the Claude API by adding two messages to the history, in order. First comes Claude's full response, appended as an assistant message. Next comes a user message containing a `tool_result` block:

```python
self.session_state.messages.append(
    {"role": "assistant", "content": response_message.content}
)
self.session_state.messages.append(
    {
        "role": "user",
        "content": [
            {
                "type": "tool_result",
                "tool_use_id": tool_use_id,
                "content": f"{result}",
            }
        ],
    }
)
```

Here `response_message` is the response in which Claude requested the tool, and its whole `content` list is stored, including the `tool_use` block. `tool_use_id` is the `id` of that block, and `result` is your function's output, formatted as a string.